**Q: So this is odd: my Linear bot, built on the Claude Managed Agents bridge quickstart, keeps replying with an old prompt or model. What's holding on to the old settings?**

The setup guide in anthropics/claude-quickstarts lists two causes. Check the line the bridge prints at startup first:

```
Using agent ... (from ...)
```

If it says `from CLAUDE_AGENT_ID`, there is no `claude-lock.json` entry and an ID from `.env` is in use; an older setup of the bridge wrote IDs there. Run `ant apply agents environments` in the bridge's directory, or delete the stale lines.

The second cause is a leftover `.env.local`. Bun loads `.env.local` over `.env`, so if you still have one from the cookbook version of this bridge, delete it.